`packages` and `allow_package_managers` go together in a Claude Managed Agents (beta) cloud environment that uses `limited` networking. Whenever `packages` names software to install in the sandbox, `allow_package_managers` has to be `true`, or the API answers the request with a 400 error. Listing the registry hosts in `allowed_hosts` does not satisfy the requirement. This Python SDK request is valid:

```python
environment = client.beta.environments.create(
    name="web-tools",
    config={
        "type": "cloud",
        "packages": {"npm": ["express@4.18.0"]},
        "networking": {"type": "limited", "allow_package_managers": True},
    },
)
```